**`crossSessionInbound` in Claude Code**

`crossSessionInbound` is a Claude Code settings key that decides what a session does with incoming messages, such as a `SendMessage` message sent by another session. It takes one of three strings. With `"accept"`, Claude Code delivers the message to Claude. With `"hold"`, it shows a notice for the message and does not deliver it. With `"refuse"`, it discards the message. The key is unset by default, and in that state Claude Code makes the decision separately for each message.